A software architect works in Claude Code's auto mode. While explaining a system layout, Claude prepares a link to a public diagram-rendering website with the whole diagram text packed into the address. The step does not go through automatically, and she wonders why a mere link is held back.

Such a link carries the content to the rendering site. Claude Code 2.1.261, released September 4, 2026, changed auto mode to treat a link that packs content into a public diagram renderer's URL as an upload to that site. As a result, it is no longer auto-approved unless the user asked for it. If she wants the rendered diagram from that site, she asks for it in her request, which is the exception the change allows.